`floor-layout.md` is one of the handoff contracts in Anthropic's claude-for-manufacturing plugin, the files that define the shape of data one skill emits and another consumes. At contract version 2, it defines the stored floor layout of a plant. The `daily-production-report` skill sits on both sides of it: that skill emits the layout at step 9a, in an attended setup turn only, and consumes it at step 9a on every later run to draw the floor view. The contract is assigned to chain 3, because the morning report inside the pulse reads the same profile.